# Deciding how to set up Anthropic's litigation-legal plugin

Three questions come up when a lawyer first runs `/cold-start-interview`, the setup skill of the litigation-legal plugin in Anthropic's claude-for-legal repository.

**Is this the right plugin?** By its own description, litigation-legal suits people who work litigation. That means in-house counsel managing a portfolio of matters, firm lawyers drafting briefs and doing discovery, and solo practitioners who do both. Someone in another area is directed to `/legal-builder-hub:related-skills-surfacer`.

**Project scope or user scope?** When the working directory is inside a project, the skill has Claude warn, one time, that the install may be project-scoped, which limits the plugin to files in that directory. A user who expects it to read documents from Downloads, Documents or Dropbox should pause and reinstall user-scoped, following QUICKSTART.md. A user willing to move files into the project folder can confirm and carry on. Working from the home directory produces no warning.

**Is the full interview worth 15 minutes?** Full setup captures the user's actual severity × likelihood bands, a settlement-authority ladder (in-house) or fee economics (solo), the outside-counsel roster, house brief style from a seed brief, privilege-log format, demand-letter templates and landscape notes. For a user who objects to the time, the skill gives this argument: matter intakes, portfolio status reports and brief drafts all read from the configuration the interview writes, so a generic configuration yields a default risk matrix, a default citation style and a generic privilege-log format. Real bands, a real authority ladder and a real brief structure are what it says separate "a litigation AI tool" from "a tool that triages and drafts the way you do." It singles out the seed documents (exemplars the user uploads) and, for firm-side users, the pivot fact from the case-theory questions.